Kenji writes the rules that flag suspicious activity at a hosting company. New reports about attacker behavior arrive faster than he can turn them into rules, test them and adjust the noisy ones. Anthropic's post "Preparing your security program for AI-accelerated offense" recommends letting models drive what it calls the "detection flywheel". The cycle has four steps: ingesting threat intelligence, generating candidate detections, hunting for matches, and tuning what fires. Anthropic's claim is that all four are now within reach of frontier models, which can run the process end-to-end. For Kenji, that means a model need not be confined to a single step, such as drafting rules, and can carry a piece of intelligence through to a tuned detection. The post offers this as one way to shorten incident response time.